**Coordinate space in the computer use toolset**

`coordinate`, `start_coordinate`, `region` and the position reported by `cursor_position` all share one coordinate space in `computer_toolset_20260801`, the Claude API computer use toolset. It is the pixel space of the full-display screenshots your application returns, with the origin at the top left. A `zoom` call, which returns an image of one region, does not alter this: later coordinates still refer to the full screenshot and never to the zoomed image. An application that scales screenshots down must scale Claude's coordinates back up before applying them to the real display.